**Moving a user to another breakout room on Android**

When a participant has to switch Zoom breakout rooms, an Android app repeats the assignment call with the destination room's ID, and that removes the participant from the room they were in. The method is `assignUser`, according to the Zoom plugin's breakout rooms reference. It sits on the Android Meeting SDK's admin helper (`admin`, from `getAdminHelper()`), which also opens rooms with `openAllRooms()`, sends a message with `broadcastToAll`, and closes rooms with `closeAllRooms()`.

```kotlin
// Move user between rooms
admin?.assignUser(userId, newRoomId)  // Removes from old room
```